**Q: Our Kubernetes values have both IPv4 and IPv6 ranges in `egress.gateway.internalCIDRs`. I assumed I could carry the list over unchanged when upgrading self-hosted Claude Managed Agents from 0.17.0 to 0.20.0. True?**

Not with IPv6 in it. The chart rejects IPv6 entries in `egress.gateway.internalCIDRs`, so remove them when you upgrade from 0.17.0 or an earlier release.

Deleting those entries is only half of the job. You also need to verify connectivity without relying on that list. Confirm that the egress gateway can reach three things without it: the Kubernetes API, DNS, and your Managed Agents server.